**How to prune computer use screenshots on a model with preserved thinking**

On Claude models with preserved thinking, the preferred way to shorten a computer use history is on-demand compaction (beta). These steps apply when compaction cannot be used and you have to prune, that is, delete older screenshots from the conversation.

Pruning has a side effect on these models. Every thinking block located after a removed screenshot, and already part of the history, becomes invalid. The Claude API can answer a request containing such blocks with a 400 error, so they need to be dropped. Claude then proceeds without the reasoning they held, which can raise output token use.

**Option A: let the API drop the blocks**

1. Remove several screenshots together.
2. Send the beta header `thinking-binding-controls-2026-08-01`.
3. Set `thinking.type` to `"adaptive"`.
4. Set `thinking.block_binding.prefix_mismatch_behavior` to `"drop_block"`.

The `thinking` part of the request body looks like this:

```json
{
  "thinking": {
    "type": "adaptive",
    "block_binding": {
      "prefix_mismatch_behavior": "drop_block"
    }
  }
}
```

Include the header and both settings on the first request after pruning, and keep including them on all requests that follow.

**Option B: remove the blocks yourself**

`"drop_block"` does not work when `thinking.type` is `"disabled"` or `"between_tools"`. If you run one of those types on a model that accepts it, find the earliest screenshot you pruned, then delete each `thinking` block and each `redacted_thinking` block that comes after that position before sending the request.